**We call Claude through cloud providers. I had the impression structured outputs were a beta limited to the Claude API. Can we use them?**

Structured outputs, which make Claude's responses follow a schema your code can parse, have stable status. They are stable on each of these platforms:

- Claude API
- Amazon Bedrock
- Amazon Bedrock (bedrock-runtime)
- Claude Platform on AWS
- Claude Models on Google Cloud (Anthropic managed)
- Claude Models on Google Cloud (Google managed)
- Microsoft Foundry

So a deployment on AWS is covered through Bedrock or Claude Platform on AWS, Google Cloud is covered under either management option, and Microsoft Foundry is included too. Confirm as well that your model supports the feature, as `claude-opus-5-6` does.